# Moving a chat harness from Claude Haiku 4.5 to Claude Haiku 5.5: what preserved thinking changes

On the Claude API, a `thinking` block carries a `signature` that records which model wrote it and the conversation that came before it. Replaying the block triggers two tests. The model check asks whether the receiving model can read blocks from the producing model. The prefix check asks whether the earlier conversation is unchanged.

An upgrade from Claude Haiku 4.5 passes the model check. Claude Haiku 5.5 reads thinking written by Claude Haiku 4.5, Claude Sonnet 5, Claude Opus 4.8 and earlier models, so a conversation begun on Claude Haiku 4.5 keeps its reasoning after the move. The reading list has limits: Claude Haiku 5.5 cannot use blocks from Claude Opus 5, Claude Opus 5.5, Claude Sonnet 5.5, or any model in the Claude Fable or Claude Mythos families.

The prefix check is where upgrades go wrong. Claude Haiku 4.5 never runs it, so code that rewrites earlier turns may have worked there without complaint. Claude Haiku 5.5 does run it. An edited history, as observed on 2026-10-14, produces one of three outcomes depending on `prefix_mismatch_behavior`:

| Setting | Result for an edited history on Claude Haiku 5.5 |
|---|---|
| `"error"` | HTTP 400 |
| `"drop_block"` | The failed block is dropped with reason `prefix_binding_mismatch` |
| unset | A `thinking_mismatch_allowed` entry is recorded |

One more restriction matters if the harness turns thinking off. The `block_binding` parameter is accepted on Claude Haiku 5.5 only alongside `thinking: {"type": "adaptive"}`. Claude Haiku 5.5 accepts `thinking: {"type": "disabled"}` at effort `high` or below, but pairing that with `block_binding` returns a 400, which means `"drop_block"` cannot be chosen while thinking is disabled.